`mid-conversation-system-clear-at-2026-08-21` is the beta header required for turn-scoped system messages in the Messages API. These are `role: "system"` messages that use the `clear_at` field so that the model receives them for one turn only. The feature is in beta, and it is offered on the same models and platforms as other mid-conversation system messages. Claude Opus 5.6, Claude Sonnet 5.6 and Claude Haiku 5.5 are among those models.